Searching, analyzing and querying charts, dashboards, experiments, feature flags and metrics can be done directly from an AI interface, according to Amplitude's listing in the Claude marketplace. This is possible, the listing says, because AI assistants are integrated with the user's product data. The piece that it credits with that integration is the Amplitude MCP server.